**Q: Once I choose how student work gets reviewed in the legal-clinic plugin, I'm locked in, aren't I?**

You aren't. The choice can be changed later by editing CLAUDE.md, the configuration file that the setup writes for the clinic.

The decision comes in Part 3 of the cold-start interview in Anthropic's legal-clinic plugin, a part the skill calls "the key design question." The professor picks one of three supervision styles: a formal review queue, configurable flags with informal review, or lighter-touch. That answer feeds `/supervisor-review-queue` and the flag-triggering logic in `/draft`, `/client-letter` and `/status`. A formal queue turns the queue skill on, configurable flags only surface triggers, and lighter-touch suppresses the queue entirely.